Granting a colleague access to Safety Cases, the investigation requests that Enterprise Frontier Safeguards (beta) places in an Amazon S3 Case bucket, involves both S3 and KMS permissions. Reading takes `kms:Decrypt` on the bucket's key, `s3:GetObject` on the prefix and `s3:ListBucket` on the bucket. If the colleague will also submit responses as a reviewer, add `kms:GenerateDataKey` on the key and `s3:PutObject` on `review-responses/*`. Other parts of `transcripts/` may contain requests that never become a Safety Case, so confine listing to the needed prefix using an `s3:prefix` condition.